Elin's literature-review app hands long jobs to a subagent, a helper agent started through the Agent tool. During those jobs her interface sat silent for minutes, so she ran a fake spinner on a timer. The Claude Agent SDK for TypeScript gave her a real signal in version 0.3.257, which changed Agent tool calls to emit the periodic `tool_progress` heartbeat, marked `heartbeat: true`, like other long tools. Elin upgrades and drives her "still working" indicator from those frames. One rule matters for her second indicator, which shows that a subagent is retrying: heartbeat frames never clear a `subagent_retry` indicator. Her handler therefore refreshes the activity display on a `tool_progress` frame with `heartbeat: true` and leaves the retry display untouched.